Grant Guardian, the Patrick J. McGovern Foundation's tool for reviewing nonprofit finances with Claude, had reached users well outside the foundation when its Claude Enterprise case study was written. According to that case study, over 100 philanthropies across the United States were using it, and the foundation had processed hundreds of grants since the tool's launch.